Mistakes in a sailing-school booking bot surface only when someone runs it. Last week a contributor passed a number where a Claude request expected a string, and VS Code showed no warning.

The Anthropic Python SDK already carries the type information to catch bugs earlier. Nested request parameters are `TypedDict`s, meaning dictionaries with declared keys and value types. Responses are Pydantic models, meaning objects with typed fields. Because both directions are typed, the editor can offer auto-complete and documentation while a contributor writes a request or reads a reply.

To see type errors in VS Code too, set `python.analysis.typeCheckingMode` to `basic`:

```json
{
  "python.analysis.typeCheckingMode": "basic"
}
```

With that setting in place, type errors in the bot's SDK calls appear in the editor while the code is being written.